**Q: We sort a huge number of support tickets into categories and write a short summary of each. My impression is that Claude Haiku 5.5 is meant for this kind of bulk job. Is that right?**

Yes, that matches how Anthropic describes the model. Claude Haiku 5.5 (`claude-haiku-5-5`) is built for high-volume, cost-sensitive work, meaning jobs where many requests run and the price of each one matters. Anthropic gives four examples: summaries, classification, database queries and subagent tasks. Sorting tickets into categories is classification, and the short write-ups are summaries, so your workload covers two of the four. A subagent task is a piece of work that one agent hands off to another as part of a larger job.